**When RAG chunks lack context**

Traditional retrieval-augmented generation (RAG) usually cuts documents into smaller pieces, called chunks, so that retrieval is efficient. Many applications do well with this approach. Trouble can arise when a single chunk does not carry enough context on its own. The fix described in the Claude Cookbooks is to attach relevant context to every chunk first and embed it afterwards. This method is called Contextual Embeddings, and the guide that teaches it is "Retrieval Augmented Generation with Contextual Embeddings" in anthropics/claude-cookbooks.